An interactive-login token, the kind that the Anthropic CLI issues through `ant auth login`, belongs to one organization and to no more than one workspace. The Claude API shows that token only the resources of its workspace. A single login therefore cannot cover several workspaces. The `ant` answer is named profiles, which are separately saved logins: create one for each workspace you use.

```sh
ant auth login --profile staging
ant auth login --profile production
```